**Q: Isn't "Claude Models on Google Cloud (Anthropic managed)" just the new name for Claude on Vertex AI?**

No, these are two separate offerings. Vertex AI is operated by Google, and Claude there is now called "Claude Models on Google Cloud (Google managed)", part of Google Cloud's Agent Platform. That Google-managed offering has its own endpoints, its own request format and its own feature set, and its SDK client is `AnthropicVertex`.

Claude Models on Google Cloud (Anthropic managed) is the Claude API operated by Anthropic and reached through a Google Cloud project. Its request bodies and responses are the Claude API's, and its Python and TypeScript client is `AnthropicGoogleCloud`. The renamed Vertex AI offering is the one marked "(Google managed)", so read the parenthetical before choosing a client.